An Admin API key can make just one change to a workspace's inference data settings through the public beta Anthropic Terraform provider: setting `safeguards_storage` to `none`. Even that is allowed only if the organization is on zero data retention and no storage gets detached by the change. Any other setting calls for a different credential, either an OAuth token or an API key owned by a user or a service account. These rules govern the `inference_data_privacy` argument of `anthropic_beta_workspace`.